A 2.4-point lead turned into a 2.2-point deficit when the scoring basis widened from 44 fully graded tasks to all 50 and any refused or stopped attempt earned 0. The lead had a 95% interval of 1.0 to 3.8, clear of zero. The deficit, 54.6% against 56.8%, had an interval of -7.6 to 3.2, which spans zero. This reversal describes Claude Opus 5.5 at `medium` effort measured against Claude Sonnet 5.5 at `high` in Anthropic's November 3, 2026 runs on the research benchmark DeepResearch Bench II.